A quantitative researcher at a fund wants an AI coding assistant on her desk, and her manager asks how the firm would know who ran what, and what limits would apply. Anthropic's guide "The AI investment firm" describes how investment firms handle this with Claude Code. Developers and quants work in it under three controls: per-user attribution, sandboxing, and a shared library of approved skills. The guide files this under running Claude Code under the firm's controls, one of its main back-office use cases. Her manager also wonders whether the tool is only for programmers. According to the guide, analysts, operators, and support staff are starting to work in Claude Code too, so its use is beginning to reach beyond the engineering and quant desks.